A request that retrieves a Plugin by ID in a Claude Enterprise organization can go out with no beta header at all, provided that it carries `anthropic-version`, for example with the value `2026-10-21`. Sending neither header breaks the rule of the Claude API's Get Plugin endpoint, `GET /v1/organizations/plugins/{plugin_id}`. The beta header in question, which this Plugins API endpoint accepts without demanding it, is written as follows:

```
anthropic-beta: ce-plugins-2026-09-01
```